Input token counts jumped on a gym chain's membership chatbot, although nobody had touched the system prompt. The only change was that a developer had attached sample inputs to two tools sent to Claude Haiku 5.5 through the Claude API: four simple ones for class lookup and three layered ones for family plans.

The samples explain the rise. Entries in `input_examples`, the optional array of example inputs on a tool definition, are included in the prompt, so each one adds input tokens. An example with a few flat values costs about 100 tokens, and one with nested objects about 200.

By those estimates, the four flat samples add roughly 400 tokens and the three nested ones roughly 600, or about 1,000 in total. The developer can drop the class lookup samples and keep the family plan ones, since examples are most useful on complex tools.